Amara runs programs at a refugee support organization and has just finished filling in a planning template about her case-note process. The problem is now written down, yet she still doesn't know what an AI could do about it.

The next step in Claude.ai is to give Claude the completed workflow improvement template and ask for solution recommendations. She tells Claude the template is done, asks it to review her responses, and requests four things:

1. How Claude can specifically address the challenges she outlined.
2. Which Claude features would be most valuable, such as Extended Thinking, file creation, or MCP connections, which link Claude to outside tools.
3. A practical step-by-step workflow she can implement.
4. Any templates or examples she will need.

The reply shows which parts of her process Claude can improve and how the workflow would look in practice.